`SendUserFile` is a Claude Code tool that delivers files from the session to the Claude app, with a caption if Claude adds one. Typical files are a generated report, a diagram, or a screenshot. The tool requires the desktop app, Remote Control, or a cloud session. When it runs with Remote Control or in a cloud session, the files travel through Anthropic-hosted infrastructure. On third-party providers it is off in most sessions.